Safety enforcement on Claude Platform, such as a restriction or a ban, can be aimed at a single end customer rather than at the entire organization serving them. For that, Anthropic has to be able to see which API requests belong to that customer, as opposed to other customers or the organization's own usage. The mechanism is the user profile: one is created per end customer, and its ID accompanies all requests made on that customer's behalf.